**Building a reviewer subagent that cannot change files (Claude Agent SDK)**

A code reviewer or architecture analyzer needs to look at code, and it has no need to edit files or execute commands. In the Claude Agent SDK, that kind of subagent (an agent instance the main agent delegates to) is made by withholding Edit, Write, and Bash. The way to withhold them is to name only Read, Grep, and Glob in the definition's `tools` field, as this TypeScript shows:

```typescript
const agents = {
  "code-reviewer": {
    description: "Expert code reviewer.",
    prompt: "Analyze code quality and suggest improvements.",
    tools: ["Read", "Grep", "Glob"]
  }
};
```

Turning on `memory` for such a subagent would give it Write and Edit despite the list.